**Q: Every week I click through our Claude usage dashboards or export the data to answer one question from my boss. Can I just ask Claude instead?**

Yes, if your organization is on the Enterprise plan and you have access to the analytics dashboard. The feature is called analytics chat. You type a question about your organization's usage in plain language, such as "What's our seat utilization rate?" or "Show me daily spend for the last 30 days." Claude runs the right query against your organization's data and replies with a chart and a short summary of what it found. For the usage questions it supports, that replaces moving between dashboard tabs or exporting data first.